`plugin_installation_preference_updated` is the Compliance API Activity Feed event emitted when a plugin installation setting is set or removed in a Claude Enterprise organization. Installation settings, managed through the Plugins API, control who can use an organization-owned plugin. The event does not identify the plugin by its `id`. It uses the plugin's `name` and `marketplace_id`.